**Q: I always assumed a Stop hook that blocks every time would trap Claude Code in an endless loop. Mine gave up after several rounds. What happened?**

You reached the continuation cap. Claude Code limits consecutive stop-hook continuations to 8: once stop hooks have kept the turn going eight times in a row, Claude Code overrides the next block and the turn ends. The word "consecutive" matters, because every tool call that Claude makes resets the count. A turn in which Claude calls a tool between blocks starts counting afresh, so the cap bites on an unbroken run of continuations with no tool use. If eight is too few for your workflow, set `CLAUDE_CODE_STOP_HOOK_BLOCK_CAP` to raise the limit.